One client of a marketing-analytics product has rebranded, and the developer needs the new company name reflected on Claude Platform. He planned to resend the entire record and to blank an outdated detail by sending an empty value. The record is a user profile, which describes one end customer.

`POST /v1/user_profiles/{id}` is the call to use when an end customer's details or account status change, as with a rebrand or a suspension. It alters only the fields in the request, so sending `name` alone is enough. Both `name` and `access_type` replace the stored value.

Blanking a detail is where his plan breaks. Every field sent inside `external_user_details` replaces its stored value, but a value there can't be cleared: the API rejects `null` with a `400`. He can overwrite the outdated detail with a new value or leave it out of the request.